An engineer connecting a warehouse inventory assistant to the Claude API has copied his cluster's identity URLs from an old wiki page. He suspects a typo, isn't certain outsiders can reach the key endpoint, and would rather find out before creating anything in the organization.

The **Connect workload** wizard in the Claude Console, which sets up Workload Identity Federation, includes an optional **Verify issuer** step for this. The issuer is the registration of his identity provider, and the step dry-runs its configuration while no resources exist yet.

Verification confirms that Anthropic can both fetch and parse the JWKS, the public keys that verify token signatures, from the URLs he entered. An unreachable endpoint or a configuration mistake surfaces at this early stage, and he can correct the URLs before the wizard creates the issuer, service account and federation rule.